**Q: Cookbooks research-agent image: which port, and what do I probe to see if it's alive?**

The research-agent image in the hosting example of Anthropic's claude-cookbooks (`claude_agent_sdk/hosting/`) listens on port 8000. For a probe, use `GET /health`, which is the liveness check meant for orchestration:

```
GET  /health
     → 200 {"status": "ok"}
```

A live server answers with HTTP 200 and the JSON body `{"status": "ok"}`. The endpoint remains open even when the optional `AGENT_AUTH_TOKEN` variable is set, since that token guards only the `/sessions/*` routes. Port 8000 itself should not be exposed directly to the internet, because the server has no authentication by default.